The prefix check on Claude Fable 5.2 and Claude Mythos 5.2 returns a 400 error when content before a thinking block has changed. Code that builds its own Claude API requests needs to meet several conditions to avoid this. It keeps `system` and `tools` identical for the whole conversation. It only adds to `messages`, never changing, reordering, or removing an earlier message. It returns each assistant turn exactly as the API delivered it, with every block in the original order. Test any code that misses a condition before switching to these models.